**Q: I'd like an exhaustive switch statement over everything Claude's web search tool can report as a failure. How many cases, and what does each mean?**

Six cases cover it. On the Claude API, each value appears as `error_code` in a `web_search_tool_result_error` object:

| `error_code` | Meaning |
|---|---|
| `too_many_requests` | The rate limit was exceeded |
| `invalid_tool_input` | A search query parameter was invalid |
| `max_uses_exceeded` | The maximum number of web search tool uses was exceeded |
| `query_too_long` | The query is over the maximum length |
| `request_too_large` | The search request is too large, typically from a long domain filter list |
| `unavailable` | An internal error occurred |

Read these from the body, because the HTTP status is still 200. A search with no matches needs no case here, since it returns an empty `content` list.